Marta runs operations for a small online furniture shop. She has a token for the shop's inventory service and wants Claude Tag sessions to be able to use it. She also wonders whether a typo in the token would be caught when she saves it.

The call she needs is Create Bundle Credential, in the beta organization API. It adds a credential to a Claude Tag Bundle, which holds credentials for the sessions that use it:

```
POST /v1/organizations/claude_tag/bundles/{bundle_id}/credentials
```

A typo would not be caught by the inventory service at this step, because the secret is not tried against the service. A successful create therefore says nothing about whether the token works. No response returns the secret either, so Marta cannot read it back later to check it. She verifies the token before she sends it.